# Design note: how bootstrap configuration reaches Claude Desktop on 3P

Claude Desktop on 3P can take settings from a bootstrap server, which returns a configuration for each user. Three keys, all available since version 1.10628.0, define where the app fetches from, whether it fetches, and how the user signs in.

**Where.** `bootstrapUrl` is a string holding an HTTPS endpoint. The endpoint returns a per-user JSON config overlay. Values in the response override local settings and become read-only.

**Whether.** `bootstrapEnabled` is a boolean that defaults to `true`, in which case the app fetches the settings from the bootstrap config URL at launch and applies them. Setting it to `false` skips the fetch while the URL stays saved, so the URL does not have to be deleted to pause bootstrapping.

**Who.** `bootstrapOidc` is an object that identifies the organization's OpenID Connect (OIDC) identity provider. The user signs in through a browser, and the resulting token is sent as Bearer to the bootstrap server. With the key unset, the bootstrap sign-in uses a device code on the bootstrap server's own origin.

**Delivery constraint.** Many Claude Desktop on 3P keys can be returned by a bootstrap server, but these three cannot. They carry the MDM only label, meaning that they can be set only in a device management (MDM) profile or in the local configuration file. If a bootstrap response includes `bootstrapEnabled`, `bootstrapUrl` or `bootstrapOidc`, the app ignores them. None of the three is available in the Admin Console.